**I'm guessing cron-driven Claude agents need one of the newest flagship models. We're still on claude-sonnet-4-6 and claude-haiku-4-5-20251001. Forced upgrade?**

No upgrade is required, because Managed Agents scheduled deployments (beta) support both of those models. The full list covers five families:

- **Sonnet:** claude-sonnet-5-6, claude-sonnet-5-5, claude-sonnet-5, claude-sonnet-4-6
- **Haiku:** claude-haiku-5-5, claude-haiku-4-5-20251001
- **Opus:** claude-opus-5-6, claude-opus-5-5, claude-opus-5, claude-opus-4-8, claude-opus-4-7, claude-opus-4-6, claude-opus-4-5-20251101
- **Fable:** claude-fable-5-2, claude-fable-5-1, claude-fable-5
- **Mythos:** claude-mythos-5-2, claude-mythos-5-1, claude-mythos-5, claude-mythos-preview

A scheduled deployment lets an agent start sessions by itself on a cron schedule, and it works with an agent that uses any model named here.